An architect's office has sketches saved outside Zoom and wants a tool that sends them up so they can become whiteboards, and that can later pull an imported file back down. The office's IT contractor is unsure whether one permission covers both directions.

It does not, according to the granular OAuth scopes reference (`granular-scopes.md`) in the partner-built Zoom plugin of Anthropic's knowledge-work-plugins repository. That reference lists the OAuth scopes, or permission strings, for each Zoom API endpoint, and its Whiteboard File table splits the two directions:

- Upload file for whiteboard import: `whiteboard:write:file` or `whiteboard:write:file:admin`
- Download Imported Whiteboard File: `whiteboard:read:file` or `whiteboard:read:file:admin`

Sending a sketch up is a write, and fetching the imported file is a read. A tool that does both needs a scope from each line.